Eligible for HIPAA, and eligible for zero data retention with restrictions on Covered Models: these two statuses describe a Claude Messages API request that changes system instructions after a conversation is under way. The request they apply to is a call to `/v1/messages` whose `messages` array contains entries with `role: "system"`. The Covered Models restrictions are attached to the zero data retention status, while the HIPAA status is given as plain eligibility. The feature that carries both statuses is mid-conversation system messages.